Registering an in-process MCP server is something only an SDK host application can do. For that reason, Claude Code version 2.1.274 (September 17, 2026) stopped accepting such servers from four places: `.mcp.json`, settings, plugins and agent files. In any of them, Claude Code began to issue a warning and skip an MCP entry declared with this field:

```
"type": "sdk"
```